**I assumed Claude gets a text message like "tab opened" from my driver's tab actions. Should I be returning strings from them?**

The tab actions don't return strings. In a driver built on `BetaAbstractBrowserToolset20260801`, the beta browser toolset class in Anthropic's Python and TypeScript SDKs, the four tab members return these values:

- `new_tab` returns a tab entry.
- `switch_tab` also returns a tab entry.
- `list_tabs` returns a list of tab entries.
- `close_tab` returns nothing.

For all four, Claude reads only the `browser_state` block, which the SDK builds from your driver's report of open tabs and changes. That report comes from `_browser_state` in Python and `browserState` in TypeScript.